# Design note: a resource picker for an MCP host application

**Context.** Our application hosts Model Context Protocol (MCP) clients on the 2026-07-28 specification, and we need to decide how server resources reach the language model as context.

**What the protocol leaves to us.** Resources are application-driven: the host works out how to incorporate them, and MCP prescribes no particular user interaction model. Possible patterns include a tree or list view for explicit selection, search and filtering over the available resources, and automatic inclusion based on heuristics or on the AI model's selection. We chose a list view with a filter box. Adding automatic inclusion later would be equally valid.

**Data behind each row.** The picker is filled from `resources/list` results. An example entry in the `resources` array has this shape:

```json
{
  "uri": "file:///project/src/main.rs",
  "name": "main.rs",
  "title": "Rust Software Application Main File",
  "description": "Primary application entry point",
  "mimeType": "text/x-rust",
  "icons": [
    {
      "src": "https://example.com/rust-file-icon.png",
      "mimeType": "image/png",
      "sizes": ["48x48"]
    }
  ]
}
```

Our rows display `title` and `description`, draw the image from the icon's `src`, and keep `uri` for retrieval. Each icon states its own `mimeType` and `sizes`, separate from the resource's `mimeType`.

**Fields around the array.** The example result also carries `"resultType": "complete"`, a `nextCursor` that leads to the next page, and two caching fields, `ttlMs` with the value 300000 and `cacheScope` with the value `"public"`. The picker uses `nextCursor` to load further rows.

**Retrieval after selection.** The usual path is a `resources/read` request. For a `uri` whose scheme is `https://`, MCP lets a client fetch the resource straight from the web, and we take that route for such entries.